**What comes before `fetchUI()` in a Zoom Contact Center mobile app**

Presenting a channel view in a native mobile Zoom Contact Center app is the last step of a sequence. First the SDK context is initialized, early. The app then obtains the service instance, initializes it with `ZoomCCItem`, and registers its listener or delegate. Where a login is required, typically for chat and ZVA, two calls finish the job:

```
login()
fetchUI()
```

This is the common native/mobile order given in the Contact Center 5-Minute Preflight Runbook, part of the partner-built Zoom plugin in Anthropic's knowledge-work-plugins repository.